The `anthropic-beta: ce-plugins-2026-09-01` header is accepted by the Validate Plugin Marketplace Repository endpoint of the Plugins API, but it is not required. A request to `POST /v1/organizations/plugin_marketplaces/validate_repository` that omits this header must send `anthropic-version`, as in this curl option:

```bash
-H 'anthropic-version: 2026-10-21'
```

The Plugins API is available to Claude Enterprise organizations only, and not to those with HIPAA readiness enabled.